Each supplier email drafted by the `supplier-quote-request` skill in Claude for Manufacturing has a fixed set of contents. It carries the addressee, a subject line with the event reference, the RFQ package title and drawing revision, and the response due date. It also says who to send the bid to, names the technical contact, and includes a line that the bid must follow the mandated format given in the package.